**Q: What can the Zapier for Sales plugin actually do for a rep day to day?**

Its Claude marketplace listing highlights four jobs. First, Zapier for Sales can text new leads within minutes. Second, it can log call notes from Plaud, Fathom and Fireflies to the CRM, the system where a team keeps its contacts, leads and deals. Third, it can create a deal when someone books a meeting through Calendly. Fourth, it can track proposals in PandaDoc and Docusign. The listing presents these as ways of working leads and deals in Follow Up Boss, Pipedrive, Salesforce, HubSpot, Close, Zoho CRM and LeadConnector, with the plugin working through Zapier.